**Two points of no return in a database restore**

Two steps near the end of a database restore of self-hosted Claude Managed Agents delete data permanently. They differ in what they remove and in when they happen.

*First: starting the sandboxes.* This step deletes the `/workspace` files of every session created since the backup, and having idle cleanup turned off doesn't prevent it. Save the files that you want to a `.tar` file per session beforehand. Start any workers that you stopped, and only then start the sandboxes.

On Docker Compose, the rest of the stack starts from your first terminal:

```bash
docker compose up --build -d
```

On Kubernetes, deploy the sandbox chart from the old archive's top directory, where "old" means the release that the backup came from:

```bash
helm upgrade cma kubernetes/chart --namespace cma -f cma-values.yaml --wait
```

Deploying this chart restarts the dispatcher. Repeat the command for each environment with that environment's own Helm release name, namespace and sandbox values file.

*Second: dropping `_upgraded`.* This database still holds what clients wrote between the backup and the restore. Its timing is your choice, so keep it until you're sure that those records aren't needed. On Kubernetes, a database administrator connected to the `postgres` database runs:

```sql
DROP DATABASE <database>_upgraded;
```

On Docker Compose, run this in the old Compose directory:

```bash
docker compose exec -T postgres sh -c 'psql -U "$POSTGRES_USER" -d postgres -c "DROP DATABASE ${POSTGRES_DB}_upgraded"'
```